**How do I download what's actually inside an artifact through the Claude Compliance API?**

Send a GET request to the content endpoint, putting the artifact version's ID in the path:

```
GET /v1/compliance/apps/artifacts/{artifact_version_id}/content
```

This endpoint downloads the content of an artifact version for compliance purposes. The path takes an artifact version ID, which has a form like `claude_artifact_version_abc123`, so the download is of one particular version. The `/content` suffix matters: the same path without it returns only the version's metadata and no content body.